**Questions and answers: designing an agent for an absent user**

These answers follow Anthropic's guide "Building always-on agents" by William Hu, dated November 13, 2026. Always-on agents manage context across sessions and take actions without direct supervision, in brief periods of work called runs.

*How does the agent follow the user's wishes when nobody is steering it?*
Instructions about agent behavior are saved in a file of their own and loaded at the start of every run, precisely because the user won't always be present. They are one of four types of memory that the guide lists, alongside user notes, past messages and task progress.

*Where is the greatest risk?*
It lies in permissions, according to the guide, because a run holds the user's access and operates unattended by design. Every tool call needs a decision to proceed, to block it, or to wait for approval. A credential store, auto mode and deferred tool calls are the three components involved.

*Can automated review replace the user?*
Not entirely. Auto mode in Claude Code has classifiers review higher-risk actions and block the ones they identify as dangerous, which lets Claude look for a safer approach. For the most important decisions, however, the guide says that user review is still necessary.

*How often should the agent contact the user?*
Anthropic recommends building evals to tune the number of messages. An agent that sends too many becomes noisy, while one that sends too few misses things that the user needs to know. In the guide's words, "it's better for the agent to start quiet and then earn more of the user's attention over time."